# Questions and Answers: Irregular Method Names in the Managed Agents SDKs

Most resources in Claude Managed Agents (beta) use predictable method names such as `create`, `retrieve`, `update` and `list` in Python and TypeScript, or `New`, `Get`, `Update` and `List` in Go. The questions below cover names that break the pattern.

**Why is there no `sessions.resources.create`?**
Session resources are attached with `add`. Python and TypeScript code calls `client.beta.sessions.resources.add`, while Go calls `client.Beta.Sessions.Resources.Add`. The other methods on session resources are `retrieve`, `update`, `list` and `delete`.

**What does Go call the method that streams a session's events?**
It is `StreamEvents`, reached as `client.Beta.Sessions.Events.StreamEvents`. The shorter name `Stream` is a natural guess from Python's `client.beta.sessions.events.stream`, but it is wrong.

**Can a Memory Version be deleted or archived?**
Neither is possible. What a Memory Version offers in their place is `redact`: `client.beta.memory_stores.memory_versions.redact` in Python, or `client.Beta.MemoryStores.MemoryVersions.Redact` in Go. Memory store calls use their own beta header, `agent-memory-2026-07-22`, which the SDK sets.

**What does `environments.work.worker(...)` return?**
The call `client.beta.environments.work.worker(...)` is a factory for `EnvironmentWorker`, the worker class for self-hosted environments. It returns the same class that Python code can import from `anthropic.lib.environments`.

**Which other methods share that namespace?**
The `environments.work` namespace also holds the client methods `poller`, `stats` and `stop`, for example `client.beta.environments.work.stats`.